The coding helper for a greenhouse-sensor project crashes whenever Claude asks to look at `src/`. Its developer assumed that every read request names a file and tried to open the folder as one.

In the Claude API's text editor tool (`str_replace_based_edit_tool`), files and directories share one command, `view`. Only `path` differs. This input reads a file:

```json
{"command": "view", "path": "primes.py"}
```

This one lists a directory:

```json
{"command": "view", "path": "src/"}
```

Since the application runs the command itself, its Python handler has to check what the path points to:

```python
import os

def handle_view(path):
    if os.path.isdir(path):
        return "\n".join(os.listdir(path))
    with open(path) as f:
        return f.read()
```

Either result goes back to Claude in a `tool_result` block. The optional `view_range` parameter, which selects lines, applies to the file case only.